**Q: On the Claude for Manufacturing floor schematic, a machine with no data shows as 0% OEE, right?**

No. The `daily-production-report` skill in Claude for Manufacturing draws a machine with no data in grey, never as 0%. When a layout is on file, in the `### Floor layout - <site>` section of the plant profile, the floor view is drawn from the figures block, the list of figures already computed for the report, and nothing new is computed for the drawing. Two other cases have their own appearance. A mapping nobody has confirmed is a neutral outline with no figure. A machine that has data but no computable OEE (overall equipment effectiveness) is grey and reads "OEE N/A", with its reason.